Variations on real inputs make better eval cases than inventions drawn from a prompt. For a Claude-based classifier, that means the developer first supplies three to five actual examples and one sentence explaining what makes an item hard to classify, and new cases are derived from that material. The `/claude-api build-eval` workflow requires this groundwork whenever it synthesizes inputs from an app's codebase.